Tool order in the `tools` array has no effect on the Claude API's preserved-thinking prefix check. That check verifies that the conversation before a replayed `thinking` block is unchanged, and it compares `tools` as a set keyed by tool name. A request that lists the same tool definitions in a different sequence therefore matches the earlier one, and the replayed thinking blocks remain valid. The allowance covers reordering only: the tools themselves must be unchanged.